# Anatomy of a signed Activity Feed request on Claude Platform on AWS

The Activity Feed of the Compliance API carries the `anthropic_access` events that Access Transparency records when someone at Anthropic views your data. On Claude Platform on AWS, a request for those events looks like this before signing:

```http
GET /v1/compliance/activities?activity_types%5B%5D=anthropic_access
Host: aws-external-anthropic.{region}.api.aws
anthropic-version: 2023-06-01
```

**Transport and host.** The request goes over HTTPS. Replace `{region}` with the region of one of your workspaces.

**Query string.** The filter is optional and narrows the feed to Access Transparency events. The sequence `%5B%5D` is the encoded pair of brackets. It has to stay encoded, because otherwise the signature won't match.

**Credentials.** No Compliance API key appears in the request. You sign each call with your AWS credentials. Other platforms work differently: there you set up the Compliance API and create a Compliance Access Key or an Admin API key that can read the Activity Feed.

**Permission.** The IAM principal that signs needs `aws-external-anthropic:ListComplianceActivities`. Turning the Compliance API on takes a separate action, `aws-external-anthropic:UpdateComplianceSettings` on `Resource: "*"`, which the `AnthropicFullAccess` policy includes.

**Response.** What comes back also reports the state of the Compliance API. Any list, including one with nothing in it, shows that the API is on, although an event can take up to 2 business days to appear. A 400 error reading `Compliance API is not enabled for this organization` shows that it is off.